Someone who wants to search, categorize, edit and report on accounting records held in the Kick ledger, and to do it from Claude, can add a plugin for that purpose. It appears in the Claude marketplace on claude.com under the name Kick, at the address claude.com/marketplace/plugins/kick-co, and that page carries the link for adding it to Claude.